**Our production app calls the Claude API, and now half of engineering is on Claude Code through the same organization. Is all that traffic lumped together?**

No, it is kept apart. Members who sign in to Claude Code with a Claude Console account are placed in an automatically created Claude Code workspace, which separates their traffic from your other API workloads. Claude Code usage is also rate-limited separately.

To control how much of the organization's limits it can take, an admin can cap its share. The setting is under Rate limits in the Claude Console, at `platform.claude.com/spending/rate-limits`. That is the place to go if you want a ceiling on Claude Code's share alongside your production app.